Release management at a large retailer runs through an automated build-and-deploy setup that took years to stabilize. The DevOps lead responsible for it hears that a new tool will help update the company's older applications, and his first question is whether his team must abandon its existing setup to use it.

Anthropic's code modernization page answers under the heading "Made for enterprise." It describes Claude Code as integrating with existing CI/CD pipelines, version control systems and development workflows. CI/CD stands for continuous integration and continuous delivery or deployment, the automated path that builds, tests and ships code. Anthropic adds that this integration comes while ensuring enterprise-grade security and compliance. By Anthropic's description, then, Claude Code fits into the pipelines, repositories and working habits the lead already maintains. His evaluation can check those three named integration points against the retailer's own environment.